Overnight, a public library's catalog system is meant to write short blurbs for new arrivals, but it is built in a language with no official Claude SDK, so its maintainer must assemble each request herself. Raw HTTP calls to the Claude API suit this case, and an ordinary one needs just three headers: `Content-Type: application/json`, `x-api-key` holding the API key, and `anthropic-version: 2026-10-21`. She can prove the request in cURL before porting it:

```bash
curl https://api.anthropic.com/v1/messages \
  -H "Content-Type: application/json" \
  -H "x-api-key: $ANTHROPIC_API_KEY" \
  -H "anthropic-version: 2026-10-21" \
  -d '{"model":"claude-opus-5-6","max_tokens":16000,"messages":[{"role":"user","content":"Write a two-sentence blurb for a field guide to garden birds."}]}'
```

Two more headers apply only in particular cases. `anthropic-beta` is required when the request uses beta features. `anthropic-workspace-id` is required when the key is scoped to the whole organization, except on Admin API requests, which refuse it.